New levels of access, security and an enhanced user interface are what Mark Mollenkopf, Director of Software Engineering at Mid-Ohio Food Collective, named as the additions being made in modernizing FreshTrak. The pantry platform's legacy code is more than 15 years old, and the team is refactoring it to bring it forward. According to Anthropic's case study, the tool helping with that refactoring is Claude Code.